**I sorted my hillclimb `variants` array newest first. Does the order matter?**

It matters at both ends. In the `hillclimb/v2` `state.json`, the first variant in the array is treated as the baseline, so newest-first order would make your latest attempt the reference point. The winner is whichever variant id `summary.best_variant` names, and when that field is absent the last variant is assumed to have won. Put the baseline first, and name the winner explicitly whenever it isn't the final entry:

```json
{
  "variants": [{ "id": "baseline" }, { "id": "v1" }, { "id": "v2" }],
  "summary": { "best_variant": "v1" }
}
```

Without that `best_variant`, `v2` would be taken as the winner.